**Q: Say I'm reading my /pre-meeting prep doc from the Claude for Financial Advisors plugin and want to look at the original behind a citation. What does Claude do if I ask?**

The pre-meeting skill tells Claude to list `${CLAUDE_PLUGIN_ROOT}/providers/` and look for a folder named for the system that gave the citation. If there is one, Claude reads every file in it and follows what those files say about showing a cited source. This counts as your request rather than a data read, so it adds nothing to the doc. When no such folder exists, or it says nothing about showing a source, Claude tells you it can't open the source from there and gives you the citation and link as the doc carries them.